Checking an application for leftovers from another Claude model means reading both its prompt text and the code that builds its requests. Claude Code can do that reading and report what it finds. The capability comes from the Claude API skill, shipped with Claude Code, and its `prompt-audit` command. Inside a `claude` session, a single line runs it:

```text
/claude-api prompt-audit
```